After a merger, a courier company's parcel-tracking assistant must move to whichever cloud the new parent firm picks, and nobody has decided yet. The developer fears that the choice will force a change of model away from Claude Haiku 4.5.

This legacy model is offered on seven platforms:

- Claude API
- Amazon Bedrock
- Amazon Bedrock (bedrock-runtime)
- Claude Platform on AWS
- Claude Models on Google Cloud (Google managed)
- Claude Models on Google Cloud (Anthropic managed)
- Microsoft Foundry

An AWS, Google Cloud or Microsoft decision therefore leaves Claude Haiku 4.5 within reach. The model ID can differ, though. The Claude API uses `claude-haiku-4-5-20251001`, Microsoft Foundry uses `claude-haiku-4-5`, and Amazon Bedrock uses `anthropic.claude-haiku-4-5`, so the courier's configuration should hold the ID for the platform that is finally chosen.